**Q: Checking my reading of the Anthropic Terraform provider: if `server_tool_results` is null on an agent, URLs from both web_search results and web_fetch results are allowed as sources for fetching. Correct?**

Yes, that reading is right. The `anthropic_beta_agent` data source exposes `web_fetch.url_sources.server_tool_results` under `tools.agent_toolset_20260401.configs`. This read-only attribute reports which of two tools, web_search and web_fetch, have results that contribute URLs the Managed Agents agent's web_fetch tool may fetch. When nothing has been set, the value is null, and null allows both tools' results. Custom tools are covered separately by the sibling attribute `client_tool_results`. The provider, `anthropics/anthropic`, is in public beta.